A fleet-maintenance software company has an identity system that signs tokens for its servers. A developer wants its Claude organization to know about that system, and wonders how Anthropic would get the keys that the tokens are signed with.

Claude Platform's Workload Identity Federation (WIF) handles this with a federation issuer, a resource whose ID starts with `fdis_`. An issuer registers an OIDC identity provider with the organization. Its `jwks` field controls how Anthropic fetches the provider's signing keys. The field is a discriminated union, meaning that its `type` value selects the shape of the object. The three types are `discovery`, `explicit_url` and `inline`.

He registers the provider through the Admin API with an `org:admin` token. In the Python SDK the call is `client.organization.federation.issuers.create`, with `name`, `issuer_url` and `jwks` arguments.